Saving a form in a dental-supply ordering portal can set off a chain of native alerts. The driver behind an agent on `claude-opus-5-6` closes them automatically, and the developer wonders whether to merge the messages herself so that Claude isn't flooded.

The SDK browser toolset (beta, Python and TypeScript) already condenses them. The driver puts one `anthropic.tools.browser.BetaDialogDismissed(kind=..., message=...)` per dialog into the `state_changes` of its state report, or `{ type: "dialog_dismissed", kind, message }` in TypeScript. Claude then gets a line of text for each of the first three dialogs, followed by a count of any others. With seven alerts, that means three lines and a count of four.

The text sits outside the `browser_state` block, as dismissed dialogs aren't API state changes. Local paths in a dialog's message aren't hidden by the SDK, so the driver should remove any it doesn't want Claude to read.